`SymbolRun` is the `docx` JavaScript library's class for inserting a symbol into a Word document. It takes a character code in `char` and a font name in `font`. The docx-js.md tutorial in Anthropic's Resume Generator demo gives two examples, a bullet (•) in the Symbol font and a copyright sign (©) in Arial.

```javascript
new SymbolRun({ char: "2022", font: "Symbol" }), // Bullet •
new SymbolRun({ char: "00A9", font: "Arial" })   // Copyright ©
```